The agent toolset in Claude Managed Agents has a `web_search` entry, and that entry carries the web search settings for domains and location. `allowed_domains` limits results to the listed domains, `blocked_domains` excludes the listed domains, and one or the other is used. `user_location` localizes results to where the user is. Web search is on by default in the toolset, and `max_uses` is not available there.